**When commands in a peek reply run (Claude Code v2.1.287 and v2.1.290)**

A peek reply is a message you send while peeking at a background session in Claude Code's agent view (research preview). In v2.1.287, a command sent this way began running when the session's current turn ended, even commands that run as soon as you type them at a session's own prompt. A reply of exactly `/stop` was the exception and stopped the session at once. Version v2.1.290 added four more exceptions: `/model`, `/effort`, `/rename`, and `/usage` sent to a working session ran right away.